**Seeing what a memory said before the last edit**

Fetching a memory from a Claude Managed Agents memory store (beta, persistent across sessions) shows its newest state every time, since `GET /v1/memory_stores/{memory_store_id}/memories/{memory_id}` serves the latest version. Older wording, for as long as it is retained, is reached through the memory version endpoints. This Python example lists one memory's versions newest first and prints the second entry, where `mem` is the memory and `store` is its store:

```python
versions = client.beta.memory_stores.memory_versions.list(store.id, memory_id=mem.id)
version = client.beta.memory_stores.memory_versions.retrieve(
    versions.data[1].id,
    memory_store_id=store.id,
)
print(version.content)
```